A freelancer maintains a PHP online shop for a furniture maker and wants a Claude Managed Agents agent to draft product descriptions. The examples he has seen are in Python and TypeScript, and he was about to fall back on hand-built HTTP requests because he couldn't tell how the path is written in PHP.

The Anthropic PHP SDK has beta Managed Agents support. The API for agents is reached with arrows from the client variable:

```php
$client->beta->agents
```

The params are named `BetaManagedAgents*`, which means that their names begin with `BetaManagedAgents`. To find the exact classes and method signatures, he searches for that prefix in the `anthropics/anthropic-sdk-php` repository on GitHub, then writes his calls from what he finds there.